**Chat in Claude Desktop (Claude for Government setting)**

**Chat in Claude Desktop** is a setting on the Claude for Government **Config** page that lets members chat with Claude in Claude Desktop for quick questions and drafting. It is on by default. Without Chat, members cannot open their existing chats. One exception applies: from November 10, 2026, turning the setting off has no effect for members who have Cowork, the longer-task feature, in Claude Desktop 4.29.0 or later.